**A `description` checklist with four items**

The `description` of a Claude API tool is complete when it covers:

1. What the tool does.
2. When to use it, and when not to.
3. What every parameter means and how it affects the tool's behavior.
4. Important caveats or limitations.

A sample tool named `get_stock_price` handles the last item by stating that it returns the latest trade price in USD and "will not provide any other information about the stock or company."